**Q: Okay, I'm new to being an Admin and I've been clicking around Claude Console for a while. I know there's supposed to be a toggle for the thumbs up and thumbs down thing, but what heading is it under?**

Look for the heading "Usage data and feedback." It is on the Data retention page of Claude Console, which you can open directly at platform.claude.com/settings/privacy. The feedback switch for your Console organization is found there. As an Admin, you can toggle it on or off to manage whether your organization's members are able to submit thumbs up / thumbs down feedback to Anthropic.